**`name` and `config`: the inputs of a Ruby environment create call**

`name` and `config` are the two arguments given to `client.beta.environments.create` when Ruby code makes a Claude Managed Agents environment. `name` is a label such as `"my-dev-env"`. `config` is a hash, here holding `type: "cloud"` and a `networking` hash. The call returns an environment object, and its `id` has the form `env_...`.

```ruby
environment = client.beta.environments.create(
  name: "my-dev-env",
  config: {
    type: "cloud",
    networking: {type: "limited", allow_package_managers: true, allow_mcp_servers: true}
  }
)
puts "Environment ID: #{environment.id}" # env_...
```